**A chess engine's very chatty test run**

The author of a chess engine has an agent run a full regression suite that prints every position it checks. Short runs appear in full in the session, but the long one shows only its opening lines followed by a path. She wonders at what size that starts and whether the failures near the end are gone.

In Claude Managed Agents (beta), the cutoff is 100,000 characters, roughly 25,000 tokens. Any tool output above it is written to a file in the sandbox automatically, with nothing to configure. What the model gets in its place is a truncated preview plus the location of that file. The full content stays in the file, and the model can read it from there, so the late failures remain reachable. The built-in `read` tool reads files from the sandbox filesystem.